A procurement manager has watched three impressive vendor demos and read the public leaderboards, yet still cannot tell which model would do her company's work best. Balyasny Asset Management handles this question with its own evaluation systems. Chief AI Officer Charlie Flanagan told Anthropic, in an interview published September 17, 2026, that the firm tests new models on thousands of real-world financial tasks with verifiable outcomes, across equities, macro and commodities, rather than relying on general benchmarks or isolated demonstrations. He said the firm made this investment years ago and that it has served the firm extremely well. The payoff, in his account, is data-driven decisions on model choice and routing. Flanagan added that he thinks all enterprises should invest in this kind of evaluation.